After a keep-alive report from one of her machines was turned away, Amara, an infrastructure consultant, wondered whether the attempt had still bought that machine more time on its job. It had not. When the Claude API's beta Environments Work endpoints refuse a heartbeat with `heartbeat_precondition_failed`, the details arrive as a `BetaHeartbeatPreconditionFailedErrorDetails` object with two fields. One is `error_code: "heartbeat_precondition_failed"`. The other is `current_state`, a `BetaWorkLeaseState` object that shows the work item's lease as the server holds it. Inside `current_state`, the boolean `lease_extended` is always false, because a refused heartbeat does not extend the lease. Amara therefore has no case to handle in which this error reports an extension.